An attacker who wants to add their own certificate authority (CA) to a Claude Enterprise MCP tunnel can do it with a pair of credentials: one token of each of the tunnel's two kinds. One is the connect token, which authenticates the tunnel client's outbound connection. The other is a token that should not outlive the installation work. Whether you deployed on Helm or on Docker Compose, revoke it when setup is complete. That credential is the setup token.